Five ways of reaching Claude run through AWS or Google Cloud, and only two of them list Managed Agents for OpenTelemetry tracing in the Anthropic SDK, which would capture requests such as events sent to a session. Amazon Bedrock is not one of the two, nor is Amazon Bedrock (bedrock-runtime) or Claude Models on Google Cloud (Google managed). On AWS the listed choice is Claude Platform on AWS; on Google Cloud it is Claude Models on Google Cloud (Anthropic managed). Both cover all models.